**`plugins/data/.set-aside/` in Claude Code**

`~/.claude/plugins/data/.set-aside/` holds the data directories of plugins whose marketplace your organization replaced with another marketplace of the same name. Claude Code's cleanup sweep deletes them by age under the `cleanupPeriodDays` setting, counting from the day Claude Code moved them there. A shorter `cleanupPeriodDays` value in project settings has no effect on these directories. If you want to keep one, move it somewhere else before the sweep removes it.